**Our eval suite picked a winning Claude configuration. Do we flip production over and retire the tests?**

Hold off on both. First run the winner in shadow on a slice of traffic, and cut over only after that. Then keep the evaluation suite running once the switch is done.

The numbers behind these decisions move. Anthropic's published cost figures reflect list prices at the time of measurement, and they drift as models and prices change. Properties of your own workload shift them as well: your escalation rate, how cleanly your tasks split into pieces, and how long transcripts run.